**Q: Our bug only shows up under certain conditions. I think that detail is worth telling `/debug` in Anthropic's Engineering plugin, even though it's not an error message. True?**

True. One of the tips in the `/debug` skill, found in the knowledge-work-plugins repository, is to include context. It gives two examples, "This works in staging but not prod" and "Only affects large payloads", and says that a detail of this kind "narrows things fast". The first example points to a difference between environments, and the second points to a property of the input. The skill's other two tips are to share error messages exactly and to mention what changed.